A developer maintains a cost dashboard for a travel-booking chatbot that routes between several Claude models. Her spreadsheet multiplies reused prompt tokens by one fixed percentage, and she suspects the formula is off for some models.

Reads from prompt caching are priced as a share of a model's base input price, and the share differs by model:

- 2.5% on Claude Fable 5.2, Claude Mythos 5.2, Claude Fable 5.1 and Claude Mythos 5.1.
- 5% on Claude Opus 5.6, Claude Opus 5.5, Claude Sonnet 5.6 and Claude Sonnet 5.5.
- 10% on other models, such as Claude Haiku 4.5.

Her sheet needs a rate per model. Per million tokens, a read works out to $0.10 on Claude Haiku 4.5 ($1 base), $0.20 on Claude Opus 5.6 ($4 base), and $0.20 on Claude Fable 5.2 ($8 base).